**Decision guide: when `/disable` fits in legal-builder-hub**

Legal-builder-hub, a plugin in Anthropic's claude-for-legal GitHub repository, installs community legal skills. Its `disable` skill, run as `/disable [skill name]`, turns such a skill off while leaving its files on disk. The questions below show whether the command applies.

**Did the skill come through the hub?** Only community skills installed through the hub are eligible. The `disable` skill directs Claude to verify this against the install log and the installed table in CLAUDE.md, the same check used for uninstall.

**Does the skill belong to a first-party plugin?** Then the command is not an option. Claude is told never to disable a first-party plugin's skill.

**Should a community skill go quiet for a time?** Use `/disable`. Temporary quieting is one of its stated purposes, and a request such as "disable [skill]" is the example its description gives.

**Should the hooks stop while the config survives?** Hooks are automatic triggers that a skill may ship. The command is meant for this case too.

**Is the skill already disabled and wanted again?** Repeat the command with the same skill name. The workflow detects the disabled state and reverses the file rename that turned the skill off.

**Where are the full steps?** In `skill-manager`, the plugin's reference skill, which contains the detailed workflows for uninstall, disable and re-enable. The `disable` skill runs the `disable` workflow from it against the named skill, and it tells Claude to load `skill-manager` before any substantive work begins.